Turning a benchmark.json file into saved notes begins with reading the run results, noting that the with_skill and without_skill configurations were tested, and understanding the run_summary aggregates that are already calculated. Three analysis steps follow, covering per-assertion patterns, cross-eval patterns and metrics patterns in that order. The notes are then generated and finally written out. That six-step sequence is the benchmark process laid out for the analyzer agent in `agents/analyzer.md` of the skill-creator plugin.